Federated agent access in Claude Tag displays the values needed to verify Claude's identity tokens in the console. It shows three: the token issuer, the signing-key location, and your organization's **Subject prefix**, which is the string that the subjects of your agents' tokens start with. They come with copy buttons, and the setup page for each connection type says where the values go.